A furniture seller has photos of a chair, a lamp and a rug, and hopes to feed all three into one video with a bit of sound. If he picks Kling 3 Pro in QuickDesign, only one photo goes in. According to the QuickDesign skill for @quickdesign/cli, the model has no reference grammar at all, meaning no way to tag several reference images inside the prompt, and takes a single `--image` input only. Sound is possible: Kling 3 Pro can produce audio through `generate_audio`. The skill warns, however, that its voice character is generally weaker than Seedance's for speech. For Kling 3 Pro he would choose one picture, say the chair, as the `--image`. The skill recommends Kling 3 Pro only where multi-product reference fidelity is not required, so the three-item video is not its use case.